**Q: When an agent's history is compacted a second time, does the new summary cover only what happened since the first one?**

In the Claude Cookbook tutorial "Automatic context compaction" (November 24, 2025), the summaries were cumulative. The tutorial ran a five-ticket support agent with SDK-based compaction, where `compaction_control` on the beta `client.beta.messages.tool_runner` in the Anthropic Python SDK (0.74.1 or later) replaces the history with a summary once token usage passes a threshold.

The first summary held the task overview and records for TICKET-1 and TICKET-2, with TICKET-3 in progress. The second carried forward that overview and both earlier records, then added TICKET-3 and TICKET-4 as completed and TICKET-5 as in progress. Its count of finished tickets rose from 2 of 5 to 4 of 5.

Note that server-side compaction is recommended for Opus 4.6.